**Four mistaken beliefs about finishing a claude-api eval**

These corrections apply to evals built with the claude-api skill's `/claude-api build-eval` workflow and to its HTML report, `report.html`. The "full viewer" is the version of that report produced by `build-report.mjs`.

**"A script that runs is a finished eval."** The runnable script is one of four parts. Handover comes after the sign-offs are cleared, when the script is accompanied by an input set that the user reviewed, a grading method that the user validated, and a baseline number.

**"If the builder produced a file, the report is fine."** Render bugs are found by opening the report and drilling in. In the full viewer that means two or more examples in the Transcripts tab, a passing case and a failing case in the Eval table, and, whenever several variants exist, each non-baseline row of the Summary table.

**"A cost column of `$0.000` is good news."** Perf columns in the full viewer's Eval table are expected to hold non-trivial values. When a whole column reads `$0.000` or `0`, the runner did not emit that field at all. The metric panel above the same table deserves a look too: it should be understandable without explanation, and an obscure metric id is solved by adding a `label` to the metric.

**"A display problem is fixed in the HTML."** `report.html` is generated output. The correction belongs upstream, in `_state.json` or in what the runner writes as `grade`. After that edit, the report builder is run again on `.claude/hillclimb/<flow>/` to produce a fresh report.